Linked billing emails are sent by Anthropic to the members of the customer's organization who hold the Admin or Billing role. In this Claude API beta, the events that trigger an email include the creation of the connection between the app and the organization, the customer unlinking the app, and spend reaching 80 percent of the spend cap, which is the monthly limit on what the app can bill that customer.